# Worked example: importing an existing tunnel certificate

Suppose a CA (certificate authority) certificate is already attached to a tunnel, and your team now wants Terraform to manage it. The Anthropic Terraform provider, which is in public beta, models such a certificate as the `anthropic_beta_tunnel_certificate` resource. It is the CA certificate to which the server certificate of the gateway in your network must chain.

The import needs two identifiers. The first is the tunnel's ID, which has the form `tnl_...`. The second is the certificate's unique identifier, which carries the prefix `tcrt_`. They are joined with a slash, tunnel first.

A resource block describes the certificate:

```terraform
resource "anthropic_beta_tunnel_certificate" "example_beta_tunnel_certificate" {
  tunnel_id          = anthropic_beta_tunnel.example_beta_tunnel.id
  ca_certificate_pem = var.tunnel_ca_pem

  lifecycle {
    create_before_destroy = true
  }
}
```

The import command names that block and passes the combined ID, with both placeholders filled in:

```shell
terraform import anthropic_beta_tunnel_certificate.example_beta_tunnel_certificate '<tunnel_id>/<certificate_id>'
```

Two read-only attributes identify the certificate that the resource stands for. `id` holds the `tcrt_` identifier. `fingerprint` holds the SHA-256 fingerprint of the certificate's DER encoding, written in lowercase hex.

Take care with `tunnel_id` in later edits. It cannot be updated in place, so giving it another value makes Terraform destroy the certificate resource and re-create it.